# Virtual Screen Sharing in the Zoom Meeting SDK for Windows

A virtual share lets a program send frames it captures or generates into a Zoom meeting as shared content. The Zoom plugin for Claude, kept under `partner-built/zoom-plugin` in anthropics/knowledge-work-plugins, explains the technique in its Windows guide to sending raw data.

The central type is the interface `IZoomSDKShareSource`, declared in `<rawdata/rawdata_share_source_helper_interface.h>`. The guide's implementation, `ZoomSDKShareSource`, has two callbacks. The first receives the sender object, stores it and launches a detached thread. The second clears the sender, which ends the loop in that thread because the loop runs only `while (share_sender_)`.

```cpp
void onShareSendStarted(IZoomSDKShareSender* pSender) override {
    share_sender_ = pSender;
    std::thread([this]() { SendShareFrames(); }).detach();
}

void onShareSendStopped() override {
    share_sender_ = nullptr;
}
```

The separate thread is not optional. According to the guide, sending frames inside an SDK callback blocks the SDK, so raw data should always be sent from another thread.

On each pass, the loop takes an OpenCV frame in BGR color, converts it to YUV420, computes the byte length, sends it and waits 33 milliseconds:

```cpp
cv::cvtColor(frame, yuv, cv::COLOR_BGR2YUV_I420);
char* buffer = (char*)yuv.data;
int width = frame.cols;
int height = frame.rows;
int frameLen = yuv.total() * yuv.elemSize();
share_sender_->sendShareFrame(buffer, width, height, frameLen);
std::this_thread::sleep_for(std::chrono::milliseconds(33));
```

Sharing begins through the meeting's share controller, an `IMeetingShareController*` obtained from the meeting service:

```cpp
IMeetingShareController* shareCtrl = meetingService->GetMeetingShareController();
ZoomSDKShareSource* shareSource = new ZoomSDKShareSource();
shareCtrl->StartShareWithPreviewEnabled(shareSource);
```